After a routine deploy, the developer of a patent-drawing description tool notices that her assistant's effort level is no longer `xhigh`. Earlier deploys had sent a `model` object without that setting and nothing changed. This one also swapped the model.

The swap explains it. When an update to a Claude Managed Agents (beta) agent supplies `model`, the new object replaces the stored one, and omitted fields aren't kept. `effort` is the single exception, and only conditionally. With the same model `id`, leaving `effort` out preserves the stored level. With a different `id`, an omitted `effort` resets to the new model's default.

To carry her level across a model change, she states it in the Python update:

```python
updated_agent = client.beta.agents.update(
    agent.id,
    version=agent.version,
    model={"id": "claude-opus-5-6", "effort": "xhigh"},
)
```

Other `model` fields, such as `speed` and `inference_geo`, have to be resent whenever `model` is supplied.